The 5-minute TTL, the 1-hour TTL and automatic caching are all available for prompt caching on Claude Platform on AWS, where TTL (time to live) is how long cached content lasts. Prompt caching applies to tools, system prompts and message history. Its purpose is to reduce both latency and cost, and the platform offers every prompt caching capability.